**Q: If I run a disclosure through `/ip-legal:invention-intake`, I get a patentability opinion back, right?**

No. The `invention-intake` skill in Anthropic's ip-legal plugin (repository anthropics/claude-for-legal) describes its own output as "a first-pass screen by a non-specialist, not a patentability opinion." It instructs Claude to put that statement at the top of every output, and not to drop it or soften it. Three things are outside what the skill does: it does not run a prior-art search, it does not assess what is already in the art, and it does not construct claims. A prior-art search is treated as a separate step that follows the screen.